**Testing that pings are blocked between sandbox pods**

*How do I verify ping is blocked for self-hosted Claude Managed Agents sandboxes on Kubernetes? My attempt errored out. Does that count as blocked?*

It doesn't. Only `100% packet loss` shows that pings are blocked. Any other error proves nothing, so fix its cause and test again.

List the sandbox pods with their addresses:

```bash
kubectl -n cma get pods -l anthropic.com/role=sandbox -o wide
```

Choose two running pods where no session has run a command. If there aren't two, start two sessions of an agent without tools and send a message to each. Then ping the second pod from the first pod's `worker` container:

```bash
kubectl -n cma exec <first-pod-name> -c worker -- ping -c 2 -W 2 <second-pod-address>
```